Prose that stretches too far across a wide terminal can be limited in Claude Code with `maxProseWidth`. Replies in a language other than English are requested through `language`. A different role, tone, and output format for Claude comes from an output style, selected with `outputStyle`. None of the three keys is restricted in scope, so user, project, local, and managed settings files are all suitable places for them.